An interviewer who wants to dig further into a candidate's answer can ask "What was the hardest part?", "What was the outcome?", "Who else was involved and what was your specific role?" or "What would you do differently?" These probes follow behavioral questions built on openings like "Walk me through how you...", "Tell me about a time you..." and "Describe a moment when you had to...". Both lists come from the interview guide reference in the job-post-builder skill of Anthropic's small-business plugin.